Theo Goldberg, Partnerships Lead at the no-code platform Bubble, described how quickly the platform's users can release a product built on Claude. In Anthropic's case study he is quoted as saying: "A Bubble user can connect to the Anthropic API, design a full conversational UI, and ship a Claude-powered product in hours rather than weeks."